A help desk team runs its ticketing tools for Claude through two servers. The developer assumed that a conversation would stick to the server it began on, so she configured one route on a single server only and kept session handling local to it.

That assumption doesn't hold for an MCP tunnel with several installs in Claude Enterprise. An install is one copy of the tunnel stack on a cluster or host. Any connected tunnel client can receive a request, so with two installs a request can arrive at either one.

Two requirements follow. First, every install needs the same routes, so she copies the missing route to the other install. Second, each MCP server must accept a request for a session that started through another install, so the ticketing MCP server can't reject a session just because it began by way of the other host.